`/commercial-legal:escalation-flagger`, in the commercial-legal plugin of Anthropic's claude-for-legal repository, handles a deviation that exceeds the user's authority: it routes the proposed change to the right approver along with a drafted ask. `/commercial-legal:review-proposals`, in the same plugin, deals with pending updates to the playbook, the team's recorded contract positions. The deviation monitor flags positions to revise, and this command lets the user approve or reject those proposals.